# Decision guide: who acts on a "Host needs the OpenSSH client" error in Claude Desktop

Claude Desktop can make an SSH remote session connection with its built-in SSH client or with the device's OpenSSH client. This error means the built-in client connected although the host needs OpenSSH. The card gives a cause such as one of these:

- "Claude's built-in SSH can't connect through a jump host (ProxyJump)"
- `<host> needs a jump host, which Claude can't use here`
- `Claude can't check <host>'s key here`

When the card's title names a step, follow it. The title also reveals why the built-in client was used.

**The administrator acts on configuration problems.**
- "Ask your admin to change sshTransport from builtin to system-openssh": the configuration sets `sshTransport` to `builtin`.
- "Ask your admin to correct the sshTransport setting": the app can't read the value, for example because it is misspelled.

**The IT team acts when OpenSSH is absent.**
- "Ask your IT team to install Microsoft OpenSSH 9.4 or newer, then quit and reopen Claude": the app found no usable OpenSSH client.

**The user can act first in two cases.**
- "Check your network or VPN and try again, or quit and reopen Claude": the configuration from the Enterprise Admin Console or a bootstrap server hasn't loaded.
- "Quit and reopen Claude; if this comes back, ask your IT team to let Claude use the system OpenSSH client": the device couldn't start the OpenSSH client earlier in this run of the app. A repeat of this card goes to the IT team.